**Is `drop_block` a one-time setting?**

*A Claude Haiku 5.5 conversation hit the "bound to a different conversation" error. I assume I set `drop_block` on the retry and then go back to normal requests.*

That assumption is wrong: the setting belongs on the retry and on every later request in that conversation. Each of those Claude API calls needs the `thinking-binding-controls-2026-08-01` beta header, with `thinking.block_binding.prefix_mismatch_behavior` set to `"drop_block"`:

```json
{
  "thinking": {
    "type": "adaptive",
    "block_binding": {
      "prefix_mismatch_behavior": "drop_block"
    }
  }
}
```

The `type` value matters for your model. On Claude Haiku 5.5, and also on Claude Sonnet 5.5, `block_binding` works only with `thinking: {"type": "adaptive"}`. This is one of two ways to continue after that 400 error; the other is to strip the thinking blocks from the history yourself.